**Q: The Nansen plugin for Claude has a tool with "submit" in its name. Could that one place a trade or eat into my credits?**

No on both counts. The tool is `submit_feedback`, one of the three feedback tools in the Nansen plugin. The other two are `get_feedback_preferences` and `get_feedback`. The plugin's Claude marketplace listing states that the three feedback tools "are free and cannot trade or move funds." That sets them apart on cost from the plugin's 13 data tools, which use Nansen API credits and are read-only. The three feedback tools and the 13 data tools together make up the plugin's 16 tools.